**Q: What keys, tokens and IDs do I need to have ready before embedding a Zoom meeting in an iOS app?**

The Meeting SDK iOS 5-Minute Preflight Runbook in the partner-built Zoom plugin for Claude lists the required credentials in its second check. You need the Meeting SDK app credentials, meaning the Client ID and Secret. You also need a Meeting SDK signature/JWT, which is generated by the backend. Finally, you need the meeting identifiers, `meetingNumber` and the password. A ZAK, the credential that the runbook ties to host start flows, is added when needed for starting a meeting as host.